Yusuf, a university lab's research computing technician, picks `/mnt/workspace/skills/` as the place his agent should find a folder of skills from S3. Before applying, he checks whether that location is allowed.

It breaks two rules. In the Anthropic Terraform provider's `anthropic_beta_bedrock_agent` resource, a Managed Agents agent on Amazon Bedrock, `skills.s3_mount.mount_path` says where the folder is mounted in the sandbox. It cannot be `/mnt/workspace`, `/mnt/memory`, or anything under either, and it cannot end in `/`. The path must sit under `/mnt/` and use only letters, digits, `.`, `_`, `-` and `/`. No segment, meaning the text between two slashes or after the last one, may be empty, "." or "..". The whole path allows up to 1024 characters, each segment up to 255. Yusuf changes it to:

```terraform
mount_path = "/mnt/lab-skills"
```